**Artifacts and Design systems settings for moving from Claude Design**

Artifacts and Design systems are the two settings a Team or Enterprise organization keeps on so users can move their projects and design systems from standalone Claude Design (claude.ai/design) to Claude. A project or design system that moves becomes an artifact. On Enterprise plans with custom roles, each user's role needs Artifacts and Design systems as well. Standalone Claude Design closes on December 14, 2026.